**Q: How is a Windows .NET project for the Zoom Video SDK organized? I'd like to see how the wrapper and the UI apps are split up.**

The Zoom plugin's SDK wrappers guide, in Anthropic's knowledge-work-plugins repository, shows a layout named `videosdk-windows-dotnet-quickstart`. At its root are the Visual Studio solution `ZoomVideoSDK.CSharp.sln` and a `config.json` for runtime configuration, along with an `sdk/` folder of Zoom SDK files. The C++/CLI wrapper project is `ZoomVideoSDK.Wrapper`, which contains `ZoomVideoSDK.Wrapper.vcxproj`, `ZoomSDKManager.h` (the managed wrapper class) and `ZoomSDKManager.cpp`. Two C# apps sit beside it: `ZoomVideoSDK.WinForms`, a WinForms app with `MainForm.cs` and `ZoomSDKInterop.cs`, and `ZoomVideoSDK.WPF`, a WPF app with `MainWindow.xaml` and `MainWindow.xaml.cs`.